**Testing an MCP server without a subprocess**

A server written with `@modelcontextprotocol/server`, v2 of the MCP TypeScript SDK, can be tested in-process, with no subprocess launched. This differs from the stdio smoke test shown by Anthropic's mcp-builder skill, where `StdioClientTransport` runs `node dist/index.js` as a child process. The skill's Node/TypeScript SDK v2 guide refers readers elsewhere for the in-process approach and for further test patterns. They are documented at `https://ts.sdk.modelcontextprotocol.io/v2/testing.md`.